**Reviewer's briefing: what a finished funding-digest slide must pass**

The funding-digest skill in the S&P Global plugin (anthropics/financial-services repository) requires Claude to test its deal flow slide before calling it complete. Its quality assurance (QA) step has four parts.

Content QA extracts the slide's text with `python -m markitdown deal-flow-digest.pptx` so that numbers, company names, valuations and deal links can be verified. Visual QA converts the deck to PDF with `soffice.py --headless --convert-to pdf`, then to an image with `pdftoppm -jpeg -r 200`, and looks for overlaps, overflow, alignment faults, low contrast and logo sizing problems. Link QA confirms that the Capital IQ URLs hold the correct transaction IDs. The last part is a minimum of one fix-and-verify cycle.

Several of the skill's other rules give a reviewer concrete standards to compare the rendered slide against.

*Color.* Apart from logos and links, the slide should look correct from a black-and-white printer. Logos alone carry full color, links use muted blue `2B5797`, and semantic red or green is the only other colored text. Color on a background, accent bar, decorative shape or section divider breaks the rules.

*Icons.* By the skill's estimate, `simple-icons` supplies logos for roughly 43% of typical deal flow companies, so many icons will be `sharp`-generated initials. They should share one style. Gray ellipses with white initials drawn as pptxgenjs shapes are the fallback when `simple-icons` or `sharp` fails to install.

*Gaps.* A sector without rounds should be stated as "No transactions recorded in [Sector] during the period". Where most valuations are undisclosed, the slide should carry a footer note, "—" in the table, and a metric such as Median Round Size in place of Avg Pre-Money.